**The `SessionError` event (Managed Agents, Rust)**

`SessionError` reports an error in a Claude Managed Agents session (beta) and holds it in `event.error`. A Rust stream loop logs the value and continues to the next event. It doesn't break here, because a session that gives up emits an idle or terminated event afterwards, and those two events decide when the loop ends.

```rust
use anthropic::types::beta::sessions::events::BetaManagedAgentsStreamSessionEvents as Event;

match event {
    // Log and keep reading.
    Event::SessionError(event) => eprintln!("Session error: {:?}", event.error),
    _ => {}
}
```